**Q: My understanding is that the S&P Global tear-sheet skill keeps a separate template file for each type of reader. Is that so?**

It does. In Step 2 of its workflow, the tear-sheet skill from the S&P Global plugin (anthropics/financial-services) has Claude read the reference file in the skill's directory that matches the chosen audience. An Equity Research tear sheet uses `references/equity-research.md`, and an IB / M&A one uses `references/ib-ma.md`. Corp Dev requests lead to `references/corp-dev.md`, while Sales / BD requests lead to `references/sales-bd.md`.

Each of these four files defines the document's sections, a query plan describing what data to retrieve, formatting guidance and page length defaults.